Publishing a Claude Code plugin involves an entry in marketplace.json, a marketplace description, and a category with tags. A user who intends to publish gets help with each: Claude is instructed to show how the entry is added, to assist in drafting the description, and to propose the category and tags. That conditional step sits in Phase 8 (Documentation & Next Steps) of the `/plugin-dev:create-plugin` workflow in Anthropic's plugin-dev plugin.